**Decision Guide: Editing, Recording or Setup in the Meeting.ai Plugin**

The Claude marketplace listing for the Meeting.ai plugin shows four included skills: `meeting-ai-setup`, `meeting-ai-record-meeting`, `meeting-ai-edit-notes` and `meeting-ai-overview`. Each skill is a named component whose description says when it applies. The questions below sort a request among the first three.

**Is the request about access to Meeting.ai?** The `meeting-ai-setup` skill is the match when the user:
- wants to connect Meeting.ai;
- has been prompted to sign in or authorize;
- has run into an authentication error from a meeting-ai tool;
- wants to know how to switch the workspace used by the Meeting.ai connector.

**Is the request about capturing a meeting or handling a recording?** The `meeting-ai-record-meeting` skill fits when the user wants Meeting.ai to:
- record, join or take notes for an online meeting, with Zoom, Google Meet and Microsoft Teams as the platforms that the listing names;
- transcribe a recording;
- check whether a recording is done;
- stop a recording.

**Is the request about changing notes or meetings?** The `meeting-ai-edit-notes` skill is intended for a user who wants to:
- edit, rewrite, tighten or restructure the notes of a Meeting.ai meeting;
- rename a meeting;
- combine several meetings into one summary, weekly digest or project recap.

A request that mentions notes can fall under either of the last two skills. Taking notes for an online meeting belongs to `meeting-ai-record-meeting`, and reworking a meeting's notes belongs to `meeting-ai-edit-notes`.